**Price list for `claude-opus-5-6`, `claude-sonnet-5-6` and `claude-haiku-5-5`**

These three Claude API models each carry two rates per 1M tokens: one for input (the tokens sent in the request) and one for output (the tokens Claude generates).

| Model ID | Input per 1M tokens | Output per 1M tokens |
|---|---|---|
| `claude-opus-5-6` | $4.00 | $20.00 |
| `claude-sonnet-5-6` | $2.00 | $10.00 |
| `claude-haiku-5-5` | $0.10 | $0.50 |

For all three, an output token costs five times as much as an input token.